Someone who wants to begin a design in Claude can do so from any chat, from Claude Code, or from the Artifacts page. A full canvas is where each new design opens. These entry points exist because Anthropic's design product now works inside Claude, as the Claude changelog reported on December 14, 2026. That product is Claude Design.